**Can I limit how much the advisor model writes each time it's consulted? I'd like to try something small like 500 tokens.**

You can limit it, but 500 is too low. The advisor tool in the Claude Messages API (beta, header `advisor-tool-2026-03-01`) takes an optional integer `max_tokens` on the tool definition, and the smallest allowed value is 1024.

```json
{
  "type": "advisor_20260301",
  "name": "advisor",
  "model": "claude-opus-5-6",
  "max_tokens": 1024
}
```

The number covers everything the advisor generates in one call, meaning its thinking and its advice text together. The executor, which is the model running your request, receives only the advice text, yet the thinking still uses up part of the allowance. When you omit the parameter, the limit is the advisor model's own output cap. Managed Agents offers no `max_tokens` option for its advisor.